On hotel Wi-Fi, Elliot points Claude Desktop at a new company server, and a dialog shows a long string of characters and asks whether to trust the machine.

That string is the fingerprint of a host key, which proves which machine he's connecting to. Before starting an SSH session, where Claude Code runs on the remote machine, he compares the fingerprint that Desktop or `ssh` shows with the machine's own fingerprint. He reads the name in the dialog or `ssh` message carefully, because the machine it names can be a jump host, and that named machine's fingerprint is the one to get.

If the two match, he selects **Trust and connect** or **Trust new key** in Desktop, or answers `yes` in the terminal. If they differ, or he can't check them, he doesn't connect: something may be intercepting the connection.